**We've relied on the SDK's fallback middleware for ages. What replaces it on requests that can pause and resume, and is the replacement equivalent?**

Server-side fallback replaces it, where that is available. The Claude SDK's fallback middleware can't be combined with Resumable Messages (beta): a request that enables the feature gets an error from the middleware, and automatic resuming doesn't work with the middleware either.

The replacement has one restriction to plan for. When the SDK resumes automatically, a turn can span several requests, and only the first request of the turn can fall back on the server. The resuming requests that follow can't. If one of them fails, the call returns its error with no token, and you start the turn again.